**Do I need to run something locally to give my agent GitHub access over MCP?**

*I thought MCP servers were always processes launched with `npx`.*

Some are, but GitHub has a remote MCP server that a Claude Agent SDK agent reaches over HTTP. Create a GitHub personal access token with read access to the repositories you want to query, and set it as an environment variable:

```bash
export GITHUB_TOKEN=YOUR_GITHUB_PAT
```

Then configure the server in the options you pass to `query()`, shown here in TypeScript:

```typescript
options: {
  mcpServers: {
    github: {
      type: "http",
      url: "https://api.githubcopilot.com/mcp/",
      headers: {
        Authorization: `Bearer ${process.env.GITHUB_TOKEN}`
      }
    }
  },
  allowedTools: ["mcp__github__list_issues"]
}
```

The token travels as a `Bearer` value in the `Authorization` header.